A freelance illustrator has heard that Claude can link to outside apps, but she suspects the selection is small and brand new. Before spending an afternoon on it, she wants to know how long it has existed and how much it covers.

The Claude directory, which lists the connectors that give Claude access to a service on a user's behalf, launched in July 2025. According to Anthropic's announcement of April 23, 2026, it had grown by then to over 200 connectors. Anthropic described them as spanning popular apps for design, finance, productivity and health. Design is the category closest to her work, and she can see whether her own tools are included by browsing the full list at claude.ai/directory/connectors. The count of over 200 describes the directory as of that April date.